The discernment-nudge skill in Anthropic's anthropics/skills repository requires an exact lead-in line for its nudge, the follow-up questions Claude appends to an answer. The line is "A few things worth a second look:", and the prompts follow it as plain bullets. The skill's example of the format:

```
A few things worth a second look:
- How do these CPL estimates compare to benchmarks in my specific vertical?
- Walk me through the reasoning behind the 70/30 split — what assumptions does it rest on?
```